Getting, creating, updating and merging CRM (customer relationship management) records each have a matching tool name in one Claude marketplace plugin: `get-records`, `create-records`, `update-records` and `merge-records`. Alongside them sit `query-data` and `add-comment`, plus `get-current-user` and `get-schema`. These eight tools are part of the set listed for Clarify, the plugin that lets users work with their Clarify CRM from Claude.